`max_tokens` can go as high as 300,000 in Claude's Message Batches API (`POST /v1/messages/batches`), the endpoint that processes Messages API requests asynchronously at 50% of standard prices. Two conditions apply. The batch has to enable the `output-300k-2026-03-24` beta, and the request has to target a model that supports that beta. Claude Opus 5.6 and Claude Sonnet 5.6 are not among the supported models, so the raised cap is unavailable to them.